Marta runs a small ceramics studio in Porto and uses Claude to draft product descriptions for her online shop. One evening she runs into a problem with the service and wants to raise it with Anthropic, but she has no idea where a person living in the European Union should start.

The place for her is the Claude Help Center page titled "Designated Point of Contact for Users in the EU". Users in the EU can open a support inquiry from that page by way of its chat tool. Marta goes to the page, opens the chat tool, and begins her inquiry there. The page also points to instructions on how to get support, which she can follow. Anthropic treats this chat tool as its single point of contact for EU users under the DSA.